Every merge to the main branch of a weather app triggers a pipeline that pushes the checked-in settings of its forecast-writing assistant. The script first fetches the current revision number and retries on conflicts, and the developer would like to drop that extra code, because only the pipeline is meant to write.

In Claude Managed Agents, an agent update sent without `version` applies unconditionally. That fits a hand-rolled sync loop where the loop owns the agent, such as a CI script pushing checked-in agent definitions with `agents.update()`. The request carries only the fields to set:

```
POST /v1/agents/{id}

{"system": "You write short local forecasts."}
```

The cost is silence. The most recent update replaces any concurrent one, and neither caller gets an error. If a teammate edits the same field by hand while the pipeline runs, one edit is lost unnoticed. Interactive callers should supply `version`, the recommended default.